`CLAUDE_CODE_PROVIDER_MANAGED_BY_HOST` sessions in Claude Code changed how they treat settings in version 2.1.300. They ignore four groups of variables found in settings: CA-bundle, tool-proxy, git TLS and git config variables, with `SSL_CERT_FILE` as one example. Under Claude Desktop the rule is narrower, and the variables are ignored only in project settings.